**A listener that keeps being torn down and rebuilt**

Fatima notices in her logs that her MCP server drops and recreates an upstream ticket-queue listener between almost every check-in from a healthy client. The client polls on schedule, so she looks at the server's timing.

Under the non-normative SDK guidance of SEP-3415, the MCP Events extension (Final, created 2026-10-05), poll subscriptions are leased. Each `events/poll` call renews the lease, and the teardown hook `on_unsubscribe` fires when it expires. Her lease window was shorter than the gap between polls. The window is configurable, as the Python example shows:

```python
server = MCPServer(
    poll_subscription_ttl=timedelta(minutes=5),
)
```

The guidance says the window SHOULD default to a small multiple of the server's typical `nextPollMs`, so that a well-behaved client never lapses between polls. Fatima sets hers to a few times that value, and the listener stays up while the client keeps polling.